**Get Eligibility List (Claude API, beta)**

Get Eligibility List is a beta endpoint of the Claude API that reads one version of an eligibility list. Its route is `GET /v1/user_profiles/eligibility_lists/{eligibility_list_id}`. An eligibility list version holds the organizations that Anthropic has determined meet the definition in one of its policies. Access is restricted: only platforms that Anthropic has approved for this can call Get Eligibility List.